Amara is preparing a talk for her engineering team on why asynchronous jobs in MCP changed shape, and she wants the background reading that explains the redesign.

SEP-2663, the Model Context Protocol Tasks Extension proposal created on 2026-04-27, names two influences. One is implementation feedback gathered since the `2025-11-25` release. The other is a set of base protocol changes included in the `2026-06-30` specification:

- SEP-2260, requiring server requests to be associated with a client request
- SEP-2322, Multi Round-Trip Requests
- SEP-2243, HTTP header standardization for the Streamable HTTP transport
- SEP-2567, sessionless MCP via explicit state handles
- SEP-2575, making MCP stateless

Those five proposals form her reading list. SEP-2260, for instance, explains why client-hosted tasks were dropped. Her slides should note that SEP-2663 is a historical record and that the current specification is authoritative.